**Troubleshooting voice mode in the Claude apps**

Voice mode has two listening styles that come up in these fixes. In hands-free mode, the default, Claude listens continuously and answers at natural pauses. In push-to-talk mode, you hold a button while you speak.

**Claude mishears you.** Find a reasonably quiet spot or change to push-to-talk, because hands-free mode works best when Claude detects a single voice. Confirm that your device's microphone permissions are enabled for Claude. Speak clearly at a normal pace; slowing down or adding artificial pauses isn't needed.

**Claude cuts in before you finish.** Pause less between thoughts, or use push-to-talk to control when Claude listens. Background noise can sometimes trigger false interruptions, so a quieter room may help.

**Claude heads in the wrong direction.** Start talking, and Claude stops and listens. For a question with several parts, it can help to ask one part at a time.

**The audio is choppy or drops out.** Check that your internet connection is stable, and close other apps that use significant system resources. Look at the battery too, since voice processing draws more power than text.

**Claude stops answering.** See whether you've reached your usage limits. Then leave voice mode, enter it again, and verify the connection.

**The app says to update.** Voice mode on a phone needs a recent version of the app. Claude for iOS requires iOS 18 or later, and Claude for Android requires Android 8.0 or later. CarPlay or a very old app version may show a different error. If your organization manages the app, ask your IT team to update it.